An IT administrator at a manufacturer reads that Claude spending can be grouped by cost code. His organization stores its data outside the US, and he wonders whether there is something he has to request or switch on.

As of the November 6, 2026 announcement, project tags for Claude Enterprise were in beta and already on for eligible organizations. Some organizations were left out at that point, including those with a HIPAA configuration, customer-managed keys, zero or minimal data retention, or data stored outside the US. His organization matches the last condition, so it was excluded as of that date. The four conditions are given as examples ("including"), so the list may not be complete. In an eligible organization, an Owner can start by creating a tag in Organization settings.